The owner of a small software firm wants a conversation panel inside his Windows product, where users type a question and watch the reply arrive as it is written. His developer uses DevExpress WinForms and has not yet chosen which AI service to connect.

Within Dx Winforms, the DevExpress plugin in the Claude marketplace, the skill `devexpress-winforms-ai-chat` addresses this. It is an AI agent skill for the DevExpress WinForms `AIChatControl`. Its coverage includes NuGet setup, the project SDK change, AI client registration, adding the control to a form, and streaming. For client registration, it names three options: OpenAI, Azure OpenAI and Ollama. The developer can compare those three with the firm's plans, and the streaming topic matches the owner's wish for replies that appear gradually.